# Worked Example: A Project Check-In with Asana in Claude

Priya manages a product launch and has connected Asana, one of Claude's interactive connectors. These connectors show live apps in the conversation instead of returning only text.

**Step 1: the question.** She asks Claude for the status of the launch. Her Asana board opens in the conversation, so she sees the tasks themselves and not just a description of them.

**Step 2: direct edits.** Priya checks off two finished tasks and updates a status by hand. Direct interaction with interactive connectors covers filtering, sorting and drilling into data, toggling settings, checking boxes, making selections, expanding or collapsing sections, and confirming actions like mark complete, send or save.

**Step 3: a request to Claude.** For a further change she types her request in the conversation input, which is also where she would refine a result or move to a different context. Claude interprets the request and updates the interface. It can take only the actions that the connector's developer has made available, and Priya approves them as she would any connector's actions.

**Step 4: the display.** Interactive connectors appear in three ways, depending on what each developer supports. A compact inline card fits a quick status update or confirmation. The side panel holds the connector beside the chat so she can watch it update, and it expands to full screen from its title bar. Fullscreen view fits a detailed project view and keeps the conversation input available.

Priya works on the web with the new Claude experience, where the side panel is rolling out, as it is in Claude Desktop. It isn't available on Claude Mobile yet.